An operations engineer is scrolling through web server logs, trying to pick out one request among thousands. A developer on her team is about to prove ownership of the company domain so he can publish an MCP server, and she wants to recognize the check when it arrives.

HTTP authentication for the official MCP Registry (in preview) makes a plain HTTPS request when the developer runs `mcp-publisher login http`. It has this shape:

```text
GET https://<domain>/.well-known/mcp-registry-auth
Accept: text/plain
User-Agent: mcp-registry/1.0
```

She can search her logs for the path or for the `mcp-registry/1.0` user agent. Timing matters too: the Registry allows 10 seconds for the whole request, so her server has to deliver the file within that window.